Players of a mobile puzzle game send crash reports with full-size screenshots, and a Claude agent sorts them. The team already caches its prompts and assumes no further savings are left to find.

Anthropic's measurement on an earlier model suggests otherwise. An issue-triage agent worked through 20 real bug reports with screenshots from a public repository, and also through a longer variant of the job with 2.6 times the tokens. With prompt caching on, input trimming cut the cost of both runs further.

Two levers on Claude Platform were used. Image resizing right-sizes vision inputs such as the screenshots. Tool search loads tool definitions marked `defer_loading` only when they are needed. The team can add both on top of caching, then check cache diagnostics to confirm that the cached prefix still survives each change.